Running several `ant` commands in one federated workload works best when the Claude access token from the exchange is kept for reuse. Configuration through flags or environment variables doesn't keep it, and each command starts a new exchange. That fails for identity tokens with a `jti` claim, including those from GitHub Actions, because Anthropic's default is to honor such a token a single time and refuse a repeat. The Workload Identity Federation setup that caches between commands is a federation profile.